**One project, four moments: when each latency reference gets opened**

A developer's Claude API application writes captions for product photos, and captions arrive slowly. Over an afternoon she works with an agent running the claude-api skill's `/claude-api latency-optimize` workflow. The skill keeps three reference files and a script beside that workflow, and the agent opens each only when the work calls for it.

*First moment: a question.* She asks whether streaming would help. Streaming is a lever, a type of change that may cut the wait, so the agent turns to its heading in `shared/latency-optimization/levers.md`. The heading describes the lever, when it fits, what it puts at risk and which docs page to fetch. Because she only asked a question, the agent describes a diff and edits nothing.

*Second moment: something will be timed.* She says to try it. Now `shared/latency-optimization/measuring.md` becomes relevant, with its guidance on logging, percentiles, comparing two versions and the probe.

*Third moment: the app won't start on this machine.* She still wants a number for the caption request. The probe, `shared/latency-optimization/latency_probe.py`, times one request shape without running the application. Its instructions are in the measuring file under the heading "The probe - timing one request shape". The agent asks for a yes before any billed run.

*Fourth moment: a longer list.* She comes back with six ideas and wants them ranked on her caption eval, the project's quality test. Weighing many changes against each other on an eval is the job of `shared/latency-optimization/search.md`, so the agent reads it at this point.